**Troubleshooting: "I can't find dark mode in the Claude Console"**

*Symptom.* You are working in the Claude Console, the web interface at platform.claude.com, and you want a darker or lighter interface, but you do not see where to change it.

*Answer.* The Claude Console does let you change its color mode. The control is named Appearance, and it is on the general settings page of your Console account. Work through these checks in order.

**Are you logged in?** The color mode is changed from within a Console account, so logging in to that account is the first step.

**Are you on the right page?** The address is platform.claude.com/settings/general. Compare it with the address in your browser, and go there directly if you are somewhere else in the Console.

**Are you looking for the right label?** The setting is listed as Appearance. Dark is one of the options under that setting.

**Are you looking for an option that exists?** Appearance has three choices:

- System
- Light
- Dark

Select Dark if a dark color mode is what you came for. Light and System are selected from the same list.

*Short version to pass to a teammate.* "Log in to the Claude Console, open platform.claude.com/settings/general, and choose System, Light, or Dark under Appearance."